**A crash on case 40 of 50**

Suppose an eval of a Claude-powered app fails while running its fortieth case out of fifty during a `/claude-api hillclimb` round. The thirty-nine finished cases survive if their output reached disk one line at a time. For that reason the runner is meant to write incrementally, adding the line for a case and repetition as soon as the case is done instead of waiting for the whole run. The file that receives these lines is the variant's `results.jsonl`.